Admins of school and team libraries on Padlet manage invitations, single sign-on (SSO), approved email domains, content safety, and attachment types, and tools named for these areas are available to Claude. Invitations appear in `bulk_invite_library_members` and `get_library_invite_links`, and SSO in `create_library_saml_connection` and `get_library_oauth_settings`. The other areas appear in `add_library_approved_domain`, `get_library_content_safety`, and `get_library_attachment_type_settings`. These tools come with the Padlet connector in the Claude marketplace.